**`include_system_cas` and `ca_file` for `https://` tunnel routes**

`upstream.tls.include_system_cas` and `upstream.tls.ca_file` are proxy settings in a Claude Enterprise MCP tunnel, and a route with an `https://` internal URL needs one of them. Set `include_system_cas` to `true` when the certificate authority (CA) is public or was added to the proxy's image:

```yaml
upstream:
  tls:
    include_system_cas: true
```

For any other private CA, point `ca_file` at a bundle that holds the CA and is mounted in the proxy's container. CAs already in that bundle must stay.